**Worked example: documenting a tool change in a hillclimb variant**

Suppose round two of a hillclimb eval edits the tool definitions of a SQL assistant. In a `hillclimb/v2` `state.json`, that round is one `Variant` object. Only `id` is compulsory; this record chooses five of the optional fields and omits `description`, `suspicious`, `errors`, `metrics` and `paired`. The model names and the `"..."` diff bodies are placeholders.

```json
{
  "id": "v2",
  "label": "Schema hints",
  "target": "tools",
  "change_rationale": "Added **column types** to the tool description.",
  "diffs": {
    "incremental": [
      { "rel_path": "tools.json", "unified_diff": "..." }
    ],
    "cumulative": [
      { "rel_path": "prompt.md", "unified_diff": "..." },
      { "rel_path": "tools.json", "unified_diff": "..." }
    ]
  },
  "model": ["model-a", "model-b"]
}
```

`target` is `"tools"` because of what was edited; the alternatives are `"system_prompt"`, `"skill"` and `"code"`.

`change_rationale` is markdown, and the report places it above the diffs so the reason is read before the change.

Both diff lists hold `{ rel_path, unified_diff }` pairs of strings. `incremental` compares v2 with v1 and comes from `change.patch`, so it shows only the tool edit. `cumulative` compares v2 with the baseline and is recomputed from snapshots, which is why it also includes the prompt edit made in round one.

`model` lists the distinct `row.model` values found among the variant's rows and may be a single string or an array. Here there are two values, so the report attaches a "mixed" chip to v2, telling readers that its rows did not all come from one model.